`ZoomCCInterface` is the entry point from which every service is obtained in the Android Contact Center examples of the partner-built Zoom plugin (GitHub repository anthropics/knowledge-work-plugins). The Kotlin samples use one getter per service: `getZoomCCChatService()` returns the chat service, `getZoomCCVideoService()` returns the video service, and `getZoomCCScheduledCallbackService()` returns the scheduled callback service. The chat example, for instance, begins this way:

```kotlin
val service = ZoomCCInterface.getZoomCCChatService()
```